**`eventId` in MCP webhook bodies**

`eventId` is the body field that identifies the upstream event in a webhook delivery under SEP-3415, the MCP Events Extension proposal of 2026-10-05. An example value is `evt_789`. A receiver that deduplicates by `eventId` MUST limit that check to one subscription, identified by the `X-MCP-Subscription-Id` header. When the same `eventId` arrives on two different subscriptions, those are two separate deliveries, and the receiver processes both of them.